The observability vendor that Sofia's company used last year is being retired. Her decommissioning checklist has one item left: the organization's configuration still holds an entry for sending telemetry there, and her Go cleanup script should remove it.

In the Anthropic Go SDK, the beta method `client.Beta.Organization.TelemetryDestinations.Delete` removes a telemetry destination. Sofia passes a `context.Context`, the `destinationID` string and an `anthropic.BetaOrganizationTelemetryDestinationDeleteParams` body. The SDK issues DELETE /v1/organizations/telemetry_destinations/{destination_id}. The result is `*anthropic.BetaDeletedTelemetryDestination`, a different type from the `*anthropic.BetaTelemetryDestination` that `New`, `Get` and `Update` return, so her script stores it in its own variable.

```go
var body anthropic.BetaOrganizationTelemetryDestinationDeleteParams
deleted, err := client.Beta.Organization.TelemetryDestinations.Delete(ctx, destinationID, body)
if err != nil {
	return err
}
```